A support lead uses a claude.ai connector for his ticket system and wants to write a Claude Code permission rule for one of its tools. He needs to know what that tool is called inside Claude Code.

Tools from claude.ai connectors that Claude Code fetches itself appear under names of the form `mcp__claude_ai_<server>__<tool>`. The name starts with `mcp__claude_ai_`, followed by the server, two underscores and the tool. An MCP permission rule matches a single tool by its full name, so for a server that appears as `tickets` with a tool named `close_ticket`, he can block that tool like this:

```json
{
  "permissions": {
    "deny": ["mcp__claude_ai_tickets__close_ticket"]
  }
}
```

Allow rules have an exception: if his organization set a connector tool to `ask` and that setting reaches his session, an allow rule for that tool doesn't take effect.